Wei runs long refactoring sessions in Claude Code and watches how much context his setup consumes. Someone recommended a third-party add-on, and he wants to know what it would put on his machine and how much room it would take before he commits.

The plugin's details in Claude Code give him that preview. A plugin is one installable bundle of components such as skills, subagents, hooks and MCP server configs, and its details can be checked before installation. Running `/plugin install` with the plugin's name opens them first. Wei sees three things there: what Claude Code will install, an estimate of the context cost, and a plain warning that Anthropic doesn't control what is inside third-party plugins. Since a plugin runs code with his privileges, he reads through those details before going ahead.